A library's reading-recommendation agent needs two logins: an OAuth connection to an MCP server and an API key for a catalogue service that it calls with `curl`. The developer has sketched a scheduled job to renew tokens and a script to hand secrets to each run.

Claude Managed Agents vaults replace both. The SDK calls live under `client.beta`, and the flow has four steps:

1. Create a vault with `client.beta.vaults.create(...)`.
2. Add credentials with `client.beta.vaults.credentials.create(...)`. MCP credentials are keyed by MCP server URL, and environment-variable credentials by `secret_name`.
3. Reference the vault when creating the session, via `vault_ids: ["vlt_..."]`.
4. Anthropic auto-refreshes OAuth tokens before they expire and substitutes secrets at runtime.

Auto-refresh needs the `mcp_oauth` credential's `refresh` block. Environment-variable credentials are not yet supported on self-hosted sandboxes.